`thread_not_found` calls for different handling depending on the turn before it. On a message thread (beta, the Messages API's briefly stored conversation), a continue request that returns this code is normally fixed by a replay, which resends the whole conversation in a new create request. If the previous reply itself came from a replay, hand-written code should stop threading and send the conversation without `thread`, instead of replaying on every turn. The Python pattern tracks this with a `replayed` flag:

```python
# code is error.details.error_code from the failed continue request
if code == "thread_unsupported_request" or (code == "thread_not_found" and replayed):
    threaded = False
```